Some Claude Enterprise features behave differently, or turn off, once an organization uses its own Azure Key Vault key, so find out which ones before you start the setup. On Claude Platform the point to plan around is older data, which remains under Anthropic's key. For that reason, pick a newly created workspace if you can, and make sure it is one that retains data. Both checks belong to the preparation for customer-managed encryption keys (CMEK).